A ceiling applies to every fallback credit: it never exceeds what the refused request read from its cache. Fallback credit is the Claude Platform beta that reprices those cached tokens when the request is retried on another model, the fallback model. The amount is measured on the prompt as the fallback model counts it. Redeeming a token does not guarantee a positive amount. The credit can be zero, for example when the fallback model's cache already holds the prompt.